**Q: I put `Read`, `Glob` and `Grep` in `allowedTools`, so my Claude Agent SDK agent is read-only now, right?**

Not through that setting. You picked the right set: `Read`, `Glob` and `Grep` let an agent do read-only analysis. But `allowedTools` in TypeScript (`allowed_tools` in Python) only pre-approves the tools it lists. The agent can still call the others, such as `Edit` or `Bash`, subject to your permission mode, the setting that controls how much human oversight applies.

For an agent whose built-in tools are limited to read-only analysis, pass `Read`, `Glob` and `Grep` as the `tools` option instead. That is the option that restricts the built-in tools to the set you give it.